**Q: Am I right that a protocol from the clinical-trial-protocol skill only claims power for the primary endpoint and makes no such promise for the secondary ones?**

That's right. The clinical-trial-protocol skill in Anthropic's anthropics/healthcare repository has the protocol state that the sample size is powered for the primary efficacy endpoint only. It also has the protocol acknowledge that the study is not formally powered for multiple comparisons across all secondary endpoints. The text notes whether secondary endpoints are expected to have greater, similar or lower effect sizes, and whether power may be sufficient or insufficient to detect clinically meaningful differences in them. If power is limited, the secondary endpoint analyses may be considered exploratory and hypothesis-generating.